**Navigating and moving teams in Zoom Contact Center**

Teams in Zoom Contact Center can have parent teams and child teams, and the API lets an integration look in both directions. Looking down from a team is GET `/contact_center/teams/{teamId}/children`, operation `getTeamChildTeams`. Looking up is GET `/contact_center/teams/{teamId}/parents`, operation `getTeamParentTeams`. When a team needs to be moved, the request is a PATCH:

```
PATCH /contact_center/teams/{teamId}/move
```

Its operation ID is `moveTeam`.